**Revoking a saved tool approval for a Desktop scheduled task**

Choosing "always allow" at a permission prompt helps later runs of a local scheduled task in Claude Code Desktop avoid stalling, but you may afterwards want to see what you granted or take an approval back. Both are done per task. Click the task in the **Scheduled** list (**Routines** if the app shows the earlier name) to open its detail page, then use the **Always allowed** panel.